A startup has an agent building an online furniture store over many working sessions. Each session ends with a test of whatever was just added. On day four someone notices that the shopping cart broke on day two, although the code changes had been reviewed and looked fine.

For agents built on Claude's computer use tool (screenshot, mouse, and keyboard control of a desktop) that span multiple sessions, Anthropic recommends running end-to-end verification at the start of each session, not only after implementation. Browser-based checks catch regressions from prior sessions that code-level review alone misses.

For this store, each session would begin with the agent opening the site in a browser and going through the full purchase flow before starting new work. Anthropic's engineering article "Effective harnesses for long-running agents" has the details.